The Jump connector for Claude provides nine tools for reading data from Jump, the AI platform for advisors and financial professionals:

- `jump_get_document_content`
- `jump_get_meeting_content`
- `jump_list_documents`
- `jump_list_meetings_beta`
- `jump_search_jump_contact`
- `jump_search_meeting_participants`
- `jump_search_meetings`
- `jump_semantic_document_search`
- `jump_semantic_meeting_search`

Each name begins with the prefix `jump_`, and the access these tools give Claude is read-only.